While drafting a setup checklist for a museum ticketing company's data warehouse, a developer listed each feed that Anthropic offers and wrote one credential beside all of them, assuming that the key behind the company's adoption charts would also cover audit records.

Audit and compliance data comes from the Compliance API, and that data uses its own key types. It therefore needs a separate line on the checklist and a separate setup, described at https://platform.claude.com/docs/en/manage-claude/compliance-api-access.

The two product analytics APIs have keys of their own too. The Claude Code Analytics API takes a Console Admin API key (`sk-ant-admin01-...`), which an organization admin creates in the Claude Console. The Claude Enterprise Analytics API takes an Analytics API key with the `read:analytics` scope, which the primary owner creates in claude.ai. Those two APIs report productivity, engagement, adoption, and cost figures, while audit data belongs to the Compliance API.